**Seeing which conda mirror was configured**

Bioinformatician Wen is retiring an old internal server that hosted conda packages. Before shutting it down, she wants confirmation that her organization's Claude Science configuration was repointed to the replacement.

The Compliance API activity feed holds that record. In the response from `GET /v1/compliance/activities`, a `ClaudeOrganizationSettingsUpdated` activity lists its changes in `updates`, and the type `claude_science_package_mirror_conda_channel_changed` identifies a change to the Claude Science package mirror for the conda channel.

```json
{
  "type": "claude_science_package_mirror_conda_channel_changed",
  "previous_value": "https://old-mirror.example.org/conda",
  "current_value": "https://mirror.example.org/conda"
}
```

Each value is a string holding the HTTPS URL of the organization's conda channel mirror, as it was saved. A null in `current_value` would tell Wen that no conda mirror is set after the change, and a null in `previous_value` that none was set before it.